**Field name for code execution usage in a Claude API response?**

It is `code_execution_requests`. The field sits inside the `server_tool_use` object, which is itself part of the response's `usage` object, alongside `input_tokens` and `output_tokens`:

```json
{
  "usage": {
    "input_tokens": 105,
    "output_tokens": 239,
    "server_tool_use": {
      "code_execution_requests": 1
    }
  }
}
```

The full path to read is `usage.server_tool_use.code_execution_requests`. In this sample, the request consumed 105 input tokens, produced 239 output tokens, and recorded one code execution request. The code execution tool is the server-side tool that lets Claude run code in a container. When it is used without `web_search_20260209` (or later) or `web_fetch_20260209` (or later), it is billed by execution time, which is tracked separately from the token counts.